**Q: While reading through the Claude Tag channel resource in Anthropic's Terraform provider, I ran into `slack_grid_channel`. What does that block actually hold?**

It holds a single nested attribute called `slack`. In `anthropic_beta_claude_tag_slack_channel`, the resource for a Slack channel set up for Claude Tag, the `slack_grid_channel` block appears under `sources.instructions` and `sources.model`, and its `slack` attribute is read-only. The provider's reference page describes `slack` as "Slack's own identifiers for the channel under that other workspace." This sets the block apart from `slack_channel` and `slack_parent_channel`, which each carry a `slack_channel_id` string directly. To reach the identifiers you go one level deeper, as in `sources.model.slack_grid_channel.slack`.